**Which statuses should code expect when editing domain entries in Claude Tag?**

Code that adds, updates or deletes a Bundle's domain entries through the Claude Tag API (a beta for Claude Enterprise organizations only) meets two statuses within this family of failures. Status `409` belongs to `domain_already_exists` alone, while the rest come back as `400`. If a message mentions a "Bundle Domain", it is talking about a domain entry. Together these failures are called domain errors.